**No log probabilities or fingerprint from Claude?**

*Set `logprobs` in my OpenAI SDK request to the Claude API and got nothing back. The system fingerprint is blank as well. Bug?*

That is expected behavior. The OpenAI SDK compatibility layer, which lets OpenAI's official SDKs call Claude models, always leaves three response fields empty: `logprobs`, `service_tier` and `system_fingerprint`. Changing the request won't help, because the request fields `logprobs`, `top_logprobs` and `service_tier` are ignored by the layer. If your evaluation harness scores outputs from log probabilities, or groups runs by fingerprint or tier, it has no values to work with on these Claude responses.